A maintenance planner is trying to understand why a conveyor failed on Thursday night. The vibration data he has ends on Wednesday evening, and it looks perfectly normal. He is tempted to conclude that vibration played no part.

That conclusion is ruled out by `absent-is-not-zero.md`, a file shared by the skills of Anthropic's Claude for Manufacturing plugin. It states that "a window that does not cover the event is not evidence about the event." A window here is the span of time that a data source covers. The file tells the plugin's skills not to reason from adjacent data as if it were the event. Readings that stop the evening before are adjacent to the breakdown, so the skills are told not to treat them as showing what happened on Thursday night.